`betas` is an optional list of strings on the `anthropic_beta_skill` resource, which manages a Claude skill in the Anthropic Terraform provider. Its values are sent in the `anthropic-beta` header in addition to the provider's own `betas`. Changing only this list updates the resource in place. If the API stops accepting a value, correct the list and run:

```shell
terraform apply -refresh=false
```